The `handoff` skill of Anthropic's On-Call Kit tells Claude to sweep every capability in `STACK.md`, the generated file mapping capabilities to a team's connected tools, over the shift window (by default the week since the last handoff). From `pager` it takes every page and incident with state, severity and resolution. From `alert-channels` it takes what fired, what people said and what never got a thread. `code` covers merges/PRs touching on-call-relevant paths, reverts and deploys, and `metrics` covers the week-over-week trend of the health signals in `ONCALL.md`. The sweep also includes every `lessons.md` entry appended that shift and each incident record's history.